Elena moved her design-tools company's Claude apps gateway to Claude Platform on AWS without writing any model list, and most built-in models routed there. Now a developer asks for Opus 5.6.

The platform resolves first-party model IDs, so most built-in models reach an `anthropicAws` upstream (Claude Code v2.1.198 or later) with no `models:` block. Opus 5.6 and Sonnet 5.6 are different: to offer either one, Elena adds the top-level `models:` block to `gateway.yaml`. Each entry has an `upstream_model` map, which gives the model's ID per upstream, and she sets its `anthropicAws` key to the first-party ID:

```yaml
models:
  - id: <model-id>
    upstream_model:
      anthropicAws: <first-party-id>
```

The angle-bracket values are placeholders for the real IDs. She adds one entry for Opus 5.6 and another if she also offers Sonnet 5.6.